The collector is running and the dashboard is built, yet a data engineer at a biotech startup sees nothing from Cowork, even though colleagues use it all day.

Cowork exports OpenTelemetry events only when an admin configures the OTLP endpoint, which is the URL of the organization's OpenTelemetry collector. Until that happens, no events are exported. On a Team or Enterprise plan, the admin does the following:

1. Opens **Organization settings > Data and privacy**.
2. Finds the Cowork item under **Monitoring**, such as **Cowork and Cowork in the cloud**.
3. Fills in **OTLP endpoint** (for example `https://collector.example.com`), **OTLP protocol** (`http/json` or `http/protobuf`), and the other fields.
4. Saves and starts a new Cowork session, since running sessions can keep the old configuration.

Sessions on a user's computer need Claude desktop app version 1.1.4173 or later. Cloud sessions need a collector reachable from the public internet.